The cold-start-interview skill of the litigation-legal plugin (GitHub repository anthropics/claude-for-legal) has a rule for practices that match none of its categories. Its examples are international arbitration, public international law, amicus-only work, academic consulting, pro bono panel, tribal court, military justice and maritime. Claude is told to invite the user to describe the practice in their own words and to build the practice profile from that free-form description. It is also told to flag which template fields were filled, adapted or left empty because they don't apply.